**Q: I was told the GitLab plugin for Claude Code only deals with repositories and merge requests. Is that all it does?**

No, its scope is wider than that. The marketplace listing for the GitLab plugin names five key capabilities. Two match what you heard: browsing and managing Git repositories, and creating and reviewing merge requests. The other three are viewing pipeline status and job logs, managing project issues and milestones, and working with project wikis. So a Claude Code user with the plugin can read the job logs of a CI/CD (continuous integration and delivery) pipeline or manage a project milestone as well as review a merge request.